A backend developer named Tomasz has a TypeScript script that asks Claude about a repository through the Claude Agent SDK. He wants to shrink that conversation afterward and log how large it was.

He needs two `query()` calls. The first builds history. The second sends the `/compact` command, which summarizes older messages, and sets `continue: true` so it acts on the same conversation:

```typescript
import { query } from "@anthropic-ai/claude-agent-sdk";

for await (const message of query({
  prompt: "Explain what this project does",
  options: { maxTurns: 2 }
})) {
  if (message.type === "result" && message.subtype === "success") {
    console.log(message.result);
  }
}

for await (const message of query({
  prompt: "/compact",
  options: { continue: true, maxTurns: 1 }
})) {
  if (message.type === "system" && message.subtype === "compact_boundary") {
    console.log(message.compact_metadata.pre_tokens);
    console.log(message.compact_metadata.trigger);
  }
}
```

The `compact_boundary` system message signals completion and appears only if compaction ran. Its `pre_tokens` value is the size Tomasz wants to log. If the first query might end in an error result, it throws, so he should put that loop in `try`/`catch`.